A session bill can rise even when some of its tokens were removed from the charge. On the Claude API this can happen when a harness edits history and lets the API discard the reasoning that no longer matches. The model may redo that thinking, and the cached messages differ starting at the first discarded block, so the discard acts as a cache-breaker. The discarded blocks themselves go unbilled. The mechanism is the beta option to drop thinking blocks that fail the preserved-thinking check, a check that only some models run.